Setup of a Claude Platform MCP tunnel (research preview) can pass the token exchange and still be refused, with the Tunnels API answering `403`. One explanation is that the federation rule's service account was never added to the workspace holding the tunnel, so add it there. The other is a gap in the rule's scope, which you close by including `workspace:manage_tunnels`.